A Claude Cowork session started on web or mobile still depends on a desktop for browsing, and the requirement differs by browser. The Claude in Chrome extension needs the session to be connected to a desktop, though the desktop app can be closed. The built-in browser needs the desktop app both open and online. In Team and Enterprise organizations with both options turned on, the user's Preferred browser toggle determines which of the two the session uses.